**Which credentials and policy does a self-hosted Managed Agents worker need on Claude Platform on AWS? I'm writing the IAM setup.**

The worker authenticates with IAM/SigV4 (AWS credentials with signed requests) or with an AWS-Console API key, plus the managed policy named `AnthropicSelfHostedEnvironmentAccess`. Put that policy name in your setup exactly as written.

One credential type to rule out is the Console-generated environment key. Those keys don't work against the AWS endpoint, so a worker configuration that depends on one has to change when it is pointed at Claude Platform on AWS. Worker authentication is one of three places where Managed Agents on this Anthropic-operated AWS offering differs from the first-party Claude API.